**Q: We configure a proxy, a custom transport and a connect timeout using `httpx` objects. What's the smallest edit to get this working on v1 of the Anthropic Python SDK?**

Change the import. In v1, any custom HTTP client, transport, timeout or limits object you pass to the client must come from `httpx2`, the API-compatible fork of `httpx` that the SDK now uses. Replace `import httpx` with an alias and the rest stays the same:

```python
import httpx2 as httpx
from anthropic import Anthropic, DefaultHttpxClient

client = Anthropic(
    timeout=httpx.Timeout(60.0, connect=5.0),
    http_client=DefaultHttpxClient(
        proxy="http://my.proxy.example",
        transport=httpx.HTTPTransport(local_address="0.0.0.0"),
    ),
)
```

If you prefer explicit names, write `import httpx2` and rename the references, for example `httpx2.Timeout`.